`CLAUDE.local.md` is a file for keeping your own uncommitted instructions in a Claude Code project, and it counts in the default check that decides whether `AGENTS.md` is read. Adding one to a project that relies on `AGENTS.md` therefore stops Claude from reading `AGENTS.md` for you. To keep the local file and still get `AGENTS.md`, open `/config` in a terminal session and set **Project instructions** to `claude-md-and-agents-md`. Direct `AGENTS.md` support requires v2.1.277 or later.